Two fields with an identical value show up when a file is deleted through the Claude API's Compliance API with `DELETE /v1/compliance/apps/chats/files/{claude_file_id}`:

```json
{
  "claude_file_id": "claude_file_xyz789",
  "id": "claude_file_xyz789",
  "type": "claude_file_deleted"
}
```

The match is guaranteed, because both always carry the ID of the deleted file. The one to read in the Delete file response is `claude_file_id`. The other, `id`, is deprecated.